**Q: Can I intercept a slash command in Claude Code before the text it turns into gets sent to Claude?**

Yes, with a hook on the `UserPromptExpansion` event. Hooks are handlers that Claude Code runs automatically at set points in its lifecycle. This event fires when a command that the user typed expands into a prompt, and it fires before that prompt reaches Claude. The hook can block the expansion, so it can stop the command rather than merely observe it.

It is a separate event from `UserPromptSubmit`, which fires when a prompt is submitted. Choose `UserPromptExpansion` when the thing you care about is the moment a typed command turns into its prompt text.